A skill author writes `items[0]`, but the pull request review sees items(0). The type `List<String>` arrives as List< String>, the `|` in a shell pipeline arrives as ¦, @alice arrives as @ alice, and each backtick arrives as ˋ. These substitutions come from Claude Code's Code Review, which alters characters in the text of any skill that the root `REVIEW.md`, the repository's file of review-only instructions, includes through a line such as this one:

```markdown
@.claude/skills/api-review/SKILL.md
```

Such a line takes effect only when `REVIEW.md` is read from a protected branch.